"Is this house a fire risk?" is the entire prompt that a junior analyst at an insurance company sends with each satellite photo to Claude on Amazon Bedrock. Her manager finds the replies too thin to act on.

For complex visual analysis like this, the Claude Academy course "Claude with Amazon Bedrock" names the key to success: a detailed, structured prompt that guides Claude through specific analysis steps, rather than a request for a simple assessment. She could turn the risk factors into steps:

```
Analyze this satellite image in these steps:
1. Look for dense, close-packed trees near the residence.
2. Check for difficult access routes for emergency vehicles.
3. Identify branches overhanging the residence.
4. Assess overall tree density and spacing.
Then give your fire risk assessment.
```

This text goes in the text part of the user message, next to the image part that carries the photo.